An aquarium-care bot written in Python drops old messages with a list slice, so it forgets the tank size that the owner gave at the start. A summary of the early chat plus the last two exchanges verbatim would serve better.

Keep-tail compaction (beta) on the Claude API does this. With the Python SDK, `client = anthropic.Anthropic()`, `SYSTEM` as the system prompt and `history` as the message list:

```python
KEEP_TURNS = 2
split = -2 * KEEP_TURNS
older, recent = history[:split], history[split:]
summary = client.beta.messages.create(
    model="claude-opus-5-6",
    max_tokens=16000,
    system=SYSTEM,
    betas=["compact-2026-09-04"],
    messages=older,
    compaction={"type": "summarize"},
)
if summary.stop_reason == "compaction":
    history = [{"role": "assistant", "content": summary.content}, *recent]
```

Only `older` is sent, because the API summarizes whatever it receives. The history is replaced only when `stop_reason` equals `"compaction"`; otherwise it stays as it was. The split assumes that each turn is one `user` message and one reply. Later requests also pass `betas=["compact-2026-09-04"]`.